**Database connection risks when moving to Managed Agents 0.20.0**

Sessions that end for good and a server that won't start are two database connection risks in an upgrade of self-hosted Claude Managed Agents to 0.20.0. Startup can be blocked by certain forms in connection strings that you wrote, so check those strings. Permanent session endings are avoided by changing how servers connect, and that change has to come ahead of the upgrade. It applies to deployments that use PgBouncer in transaction mode, and Azure's built-in PgBouncer counts.